`allowed_hosts` determines what the `web_search` and `web_fetch` tools can reach when a Claude Managed Agents environment uses `limited` networking. The tools get to the listed hosts only, and with no host listed they return no page or search result. List every site that the job reads. Each listed host becomes open to the sandbox as well. Environments are created with `client.beta.environments.create` in the TypeScript SDK's beta namespace.